**We run Claude Opus 5. Will the clock-and-urgency technique from the Claude Cookbook latency recipe work the same for us?**

It may not. The recipe "Multi-agent teams under latency pressure and budgets", published September 18, 2026, described latency incentives as a newly emerging way to steer Claude. Those incentives are a sentence saying that time matters, or a time budget displayed next to an elapsed-time clock. The notebook defaults to `claude-fable-5-1`, and the approach has not been fully tested on Claude Opus 5 and earlier models.

You can switch models with the `COOKBOOK_MODEL` environment variable, which the Python code reads for every agent, but expect the effect to vary when you do:

```python
MODEL = os.environ.get("COOKBOOK_MODEL", "claude-fable-5-1")
```